Evaluating a message thread on the Claude API takes two readings. The first is time to first token (TTFT) over the calls after a conversation's first, which are the calls a thread shortens by sending only new messages. Failed continues and retries are counted in that figure. The second is request bytes per call, kept beside TTFT because bytes vary far less than seconds.